The moderation team behind a community forum assistant wants files it can read in the company's own Google Cloud Storage bucket. The developer has configured only where sealed data goes.

Enterprise Frontier Safeguards (EFS, beta) has a second setting, **Safety Case and Transcript storage**. It picks the bucket for Transcripts and Safety Cases, which aren't sealed, so your team can read them. If the Claude Console's **Data retention** page shows it, you can choose the bucket already used for **Sealed Safety Data storage**. In the Admin API, set `inference_data_privacy.transcripts_storage` to type `external` with the same External Storage `id` (Anthropic's record of the bucket), in the same request as the attach. In Python:

```python
client = anthropic.Anthropic()

bucket = {
    "type": "external",
    "external_storage_id": "estrg_01SDCCSbTxrXDpWc1phhtcfK",
}

workspace = client.beta.organization.workspaces.update(
    "wrkspc_01AbCdEfGhJkLmNpQrStUvWx",
    inference_data_privacy={
        "safeguards_storage": bucket,
        "transcripts_storage": bucket,
        "human_review": {"type": "disabled"},
    },
    betas=["efs-2026-10-01"],
)
```